**Controlling when PR Steward merges the base branch into yours**

You can have Claude Code's PR Steward agent merge the base branch into your GitHub branch whenever yours lags, only when there's a conflict, or not at all. The three values are **When it falls behind**, **Only on conflicts**, and **Never**. This choice depends on the **Failing CI and merge conflicts** toggle being on, which is one of the **Customize** toggles under **PR Steward** in claude.ai's **Settings > Code**. The setting's name is **Update your branch from the base**.